# How to get Claude into the Extensions menu and choose a model

These steps set up Claude for Google Workspace, the sidebar that reads and edits the Google Docs, Sheets, or Slides file you have open. It is a beta for Pro, Max, Ultra, Team, and Enterprise plans, and your Google account must be allowed to install Google Workspace Marketplace apps.

1. **Install once.** A single install from the Marketplace covers Docs, Sheets, and Slides. There is no separate extension for each app.
2. **Reload files that were already open.** Extensions show up only in files opened after the install, so an older tab lacks the entry until it is reloaded.
3. **Open the sidebar.** Go to Extensions > Claude > "Open Claude". As a shortcut, press Alt+/ (Option+/ on Mac) and type "Claude".
4. **Check the file type if nothing is listed.** Claude does not appear in Word, Excel, or PowerPoint files, even when they are open in Google's editors. Convert the file with File > Save as Google Docs, Save as Google Sheets, or Save as Google Slides, and open Claude in the new file.
5. **Check the account, then ask an admin.** If a reloaded Google file still has no entry, confirm that you are signed in to Google with the account Claude was installed for. After that, ask your Google Workspace admin to confirm that Claude is installed or allowlisted for you.
6. **Pick a model.** After signing in with your Claude account, use the model selector at the bottom of the sidebar. It lists the same models your plan has in Claude. In an organization, Claude admins control which models, connectors, and skills members get, and the sidebar takes those settings from the Claude organization.